**Q: Command-line way to disable one Claude Code subagent, without editing settings?**

Use the `--disallowedTools` flag with a rule in the format `Agent(subagent-name)`:

```bash
claude --disallowedTools "Agent(Explore)"
```

`Agent` refers to the Agent tool, which Claude uses to start subagents. The name in parentheses matches the subagent's name field. This example stops Claude from starting Explore, the built-in subagent for file discovery, code search and codebase exploration. To disable a subagent that you defined, substitute its name, as in `"Agent(my-custom-agent)"`.

The flag is the command-line alternative to adding the same rule to the `deny` array under `permissions` in your settings, which works for both built-in and custom subagents.